**Q: My spreadsheet says fast mode plus shorter outputs breaks even for our Claude app. Good enough to call it within budget?**

Not yet, because an estimate doesn't qualify a pairing. When a paid latency lever is combined with offsetting savings, the pair counts only if two things are true: its measured total cost per task stays within your cost limit, and quality holds on your project's eval. A pairing can come in cheap enough and still fail on quality, or keep quality and still land over the limit. In either case `/claude-api latency-optimize` doesn't count it, but it doesn't hide the lever from you either. The lever is described along with its price.